**When building an Agent Skill, how do I decide whether something should be written guidance, a script, or a reference file?**

Match the content type to what the task demands, since each of the three has its own strength. Instructions, written in Markdown, suit flexible guidance such as a form-filling workflow. Code suits reliability: an executable script like `validate.py` gives Claude a deterministic operation to run through bash. Resources suit factual lookup, so a database schema or API documentation belongs in that category. A single Skill can combine all three, using prose to steer the work, scripts for steps that must be dependable, and reference materials for facts Claude needs to check.